The `tunnel-client` and `setup` services in `docker-compose.yaml` each get the forward proxy's address in a Docker Compose install of a Claude Enterprise MCP tunnel. Add this line under `environment` for both:

```yaml
HTTPS_PROXY: http://proxy.example.corp:3128
```

`tunnel-client` already has an `environment` key, so use it. `setup` needs one added. If you removed the `setup` service in order to use your own server certificate, skip that service.